**Q: I'm putting DevExpress reports into a Razor Pages site. Am I right that the Dx Reporting plugin has a skill for that, including the startup configuration?**

You're right. The `devexpress-reports-aspnetcore` skill in the Dx Reporting plugin for Claude is meant for integrating the DevExpress Report Viewer and the Report Designer into ASP.NET Core applications, and it names both MVC and Razor Pages as targets. Its description in the Claude marketplace includes configuring `Program.cs` with `AddDevExpressControls` and `ConfigureReportingServices`, and it also covers registering client assets. Blazor projects are handled by a different skill in the same plugin, `devexpress-reports-blazor`.